A startup founder named Leah has been building on the Claude API with help from Claude Code. She now wants to try Managed Agents and asks whether the guidance she already calls up in her terminal includes that topic or stops at the API.

The guidance is the `/claude-api` skill, invoked by that slash name in Claude Code. The changelog records, under both version 2.1.97 and version 2.1.98, that the skill was updated to cover Managed Agents alongside the Claude API. Leah therefore uses the same `/claude-api` skill for both subjects. Since the update first appears under 2.1.97, she checks that her installation is at that version or later before expecting the Managed Agents coverage.